Sofia, a release manager, sees a pull request merge with nobody's approval even though GitHub requires the **Claude Approvals** check on the default branch. The change touched only `scripts/`, and the enforced policy has rules for `src/**` alone.

A rule covers a file when its `paths` match, its `mode` is `enforce`, and it has a `verdict`. When no rule covers any changed file, Claude Approvals normally shows no check. If GitHub requires the check on the default branch, it normally ends neutral with the title **Nothing ran, not blocking: no file is covered**, and GitHub counts that as passing.

A mixed pull request behaves differently: requirements are set for the covered files only, although one person can still be required for a protected file such as `CODEOWNERS`. Sofia closes the gap with a root rule for `paths: ["**"]` that omits the `if` key.